**`reason`, `systemMessage`, and `continue` in Elicitation hook output**

The fields `reason`, `systemMessage`, and `continue` have no effect in the JSON output of a Claude Code Elicitation hook, the hook that runs when an MCP server requests user input mid-task. Claude Code discards all three. This holds for every `action` the hook returns, whether `accept`, `decline`, or `cancel`.